A junior lawyer in a retailer's legal department is about to calendar an objection deadline for a subpoena from a state where he has never practiced. He asks whether the rule cited in his triage can be trusted as it stands. It needs checking first. The subpoena-triage skill, in the litigation-legal plugin of Anthropic's claude-for-legal repository, does not validate rules across jurisdictions. Its Step 0 research produces the operative rule for the subpoena at hand, but the skill doesn't independently confirm that the rule is current or whether local variants apply. Practice varies between federal FRCP 45, state equivalents, local rules and court-specific standing orders. The rule is therefore flagged for counsel verification before anyone acts, and the response, objection and meet-and-confer deadlines carry an `[SME VERIFY]` tag. He should get that verification before relying on the date.